Tracing each claim in an earnings update back to a document is compulsory: no number goes uncited, figures give the document name and date, tables give a document reference, and page or slide numbers are added where they apply. A management quote must identify both who spoke and which document records it. Anthropic's earnings-analysis skill, in the earnings-reviewer plugin of the anthropics/financial-services repository, sets these requirements in a citations checklist labelled mandatory.